At a research lab, Dr. Okafor keeps simulation code on a network share reached through a `/net/<host>` path. On an older Claude Code build, every attempt to load a subfolder's skills with `/add-dir <subdirectory>` failed with "couldn't be resolved to a real location, so its skills, commands, and agents weren't loaded." She checked the paths, retried many times, and found nothing wrong.

Nothing was wrong with her directories. Before Claude Code v2.1.261, that message appeared for every `/add-dir <subdirectory>` when the working directory was on a `/net/<host>` automount, because Claude Code declines by design to resolve paths there. Retrying couldn't help on those versions.

Outside that case, the message means Claude Code couldn't resolve the subdirectory's real location. The remedy then is to check that the path names a real directory inside the working directory and run `/add-dir` again.